A leaked API key becomes much harder to use, according to Anthropic, when requests made with it are accepted only from addresses that its organization has approved. Someone holding such a key and calling a covered service from an unlisted address has the request refused. The feature that enforces this limit on where keys work is the IP allowlist, which an organization sets up in the Claude Console and which Anthropic released in beta in November 2026.